Pressed for time before a release, a product counsel considers skipping her usual call with the product manager. The PRD, the product requirements document, is already in the tracker, and an automated review has read it. Is the conversation still needed?

According to the launch-review skill in the product-legal plugin of Anthropic's claude-for-legal repository, it is. Among the things the skill says it does not do, the first is replacing a conversation with the PM. Its reason is that the PRD is often wrong or out of date. The skill has Claude read the PRD and check each category in the team's framework, so a stale document can misdescribe what is really shipping. The skill splits the work this way: "the review surfaces questions, a human asks them." Counsel should take the questions raised in the memo to the product manager herself.